**Ordering the steps in a timetable builder**

A school-timetable builder has Claude reserve rooms through functions in the app's own code. Long answers sometimes arrive in several pieces, and the developer is unsure when to run the functions and when to report back.

With Resumable Messages, the Claude API beta (header `resumption-2026-10-08`) that lets a turn pause and continue from a token, these client tools follow a fixed order:

1. During a pause, return every complete `tool_use` block along with the other complete blocks. Attach no `tool_result` yet.
2. Once `stop_reason` is `tool_use`, gather the calls from all of the turn's responses and run them, apart from skipped calls.
3. Add a new `user` message with one `tool_result` per call that was run. Leave `resumption` enabled and omit the token:

```json
"resumption": { "type": "enabled" }
```